Three keys are all that Anthropic's example definition uses to give Claude file viewing and editing through the Messages API, and one of the three is optional. The definition stays this small because the schema comes from Anthropic. The optional key is `max_characters`, which controls truncation of large files. The other two identify the tool: `"name"` is set to `str_replace_based_edit_tool` and `"type"` to `text_editor_20250728`. Placed in the request's `tools` list, this entry provides the text editor tool, shown here as a Python argument:

```python
tools=[
    {
        "type": "text_editor_20250728",
        "name": "str_replace_based_edit_tool",
    }
]
```